URL mode elicitation in the Model Context Protocol (MCP) 2026-07-28 specification lets a server direct a user to an external URL, and three mandatory rules control what the client does before opening it. The client MUST NOT automatically pre-fetch the URL or any of its metadata. It MUST show the full URL to the user for examination before consent. It MUST NOT open the URL without explicit consent from the user.